A museum audio-guide vendor builds a visitor chat that types out answers about each exhibit. One museum hosts on AWS and another on Google Cloud, and the vendor would rather not design a separate experience for each.

Event deltas in Claude Managed Agents provide that typing effect by previewing the agent's text during generation. They are available on four platforms, with beta status on each:

- Claude API
- Amazon Bedrock
- Claude Platform on AWS
- Claude Models on Google Cloud (Anthropic managed)

The AWS customer therefore has two options, and the Google Cloud customer has the Anthropic-managed offering. The required beta header is `managed-agents-2026-04-01`. To receive previews, a stream connection opts in with the `event_deltas[]` query parameter and the value `agent.message`. The buffered `agent.message` event, sent once the model request completes, remains the authoritative text to show the visitor.